Out of the box, the Anthropic TypeScript SDK (`@anthropic-ai/sdk`) does not support running in a web browser. The default exists to protect Claude API credentials, which anyone opening the page could copy. Two things determine whether a browser request can go through. One is the organization or workspace: some settings, such as zero data retention (ZDR), block browser traffic and return a 401 even after a developer opts in. The other is the opt-in itself, a client option:

```typescript
const client = new Anthropic({ dangerouslyAllowBrowser: true });
```

Its name is `dangerouslyAllowBrowser`, and the value must be `true`.